Subagents are specialized agents that Claude Code can spin up for large jobs such as multi-file refactors and broad codebase searches. They work in parallel, and they do so without cluttering your main conversation. Claude often starts subagents on its own, without being told to. You can also define your own custom subagents for workflows that you repeat.